**Q: What questions will I get when adding a new domain with data-context-extractor?**

Expect three. The data-context-extractor skill, in the data plugin of Anthropic's anthropics/knowledge-work-plugins repository, has an Iteration Mode for extending a company-specific data analysis skill that already exists. During that mode's Targeted Discovery step, the skill has Claude ask these domain-specific questions, with `[domain]` standing for the area being added, such as finance or product:

- "What tables are used for [domain] analysis?"
- "What are the key metrics for [domain]?"
- "Any special filters or gotchas for [domain] data?"

Together they cover the domain's tables, its metrics, and its filters and pitfalls. In the same step, Claude is told to explore the domain's tables and write a new reference file.